**Deciding whether a job belongs to the Claude Tag API**

Claude Tag puts Claude in Slack, where it answers in a thread when someone mentions it. The Claude Tag API lets code manage and inspect its settings for channels and workspaces. Three questions settle whether the API fits a task.

*Is your organization eligible?* The API is a beta feature that is offered to Claude Enterprise organizations alone.

*Is the task one that the API is meant for?* It fits these needs:

- Claude should be on only in approved Slack channels.
- Configuration should be kept in version control.
- Your team wants to manage Claude Tag with Terraform.
- You must audit Claude Tag settings.
- A script should give a channel its tools.

Access to tools is packaged in Claude Tag Bundles. A Bundle is a named set of access to your tools, and the API attaches it to a channel or to a workspace. The API can also edit a Bundle's instructions, GitHub repositories, loaded plugins, service credentials, and allowed or blocked domains.

Certain tasks remain in claude.ai. Connecting a Slack workspace is one of them, so plan for that step to happen there before your automation runs.

*Are the prerequisites in place?* Claude Tag must already be set up with at least one Slack workspace or Enterprise Grid. You also need an Enterprise Admin API key, which your organization's primary owner creates. A job that only reads settings needs the `read:claude_tag` scope. A job that changes anything needs `write:claude_tag` in addition.